**Reviewing middleware for the Claude API. Which "harmless" request cleanups tend to invalidate earlier thinking blocks?**

Look for two. Under preserved thinking, the API verifies that the conversation before a replayed `thinking` block hasn't changed, and both shortcuts change it.

The first moves a `role: "system"` message out of the conversation and into the top-level `system` field. That invalidates every thinking block in the conversation, so leave the message where the caller put it.

The second deletes `tools` from the request in order to switch tool use off. Keep the tool definitions and add this field instead:

```json
{"tool_choice": {"type": "none"}}
```

`tool_choice` is not part of the compared prefix, so changing it leaves the thinking blocks valid.